Lena administers GitHub for a university research lab. Now that Claude fixes pull requests from the lab's own machines, she needs to know whose credentials are behind each push, so that she can set branch rules correctly.

The pushes come from PR Steward, which commits to pull requests to address review feedback and attempts to fix failing checks and resolve merge conflicts. The lab runs it in a self-hosted environment. On a runner without Anthropic-managed git, PR Steward pushes with the runner's own git credentials, and the lab's runners are of that kind.

Lena therefore keeps the runner's git identity off the bypass list of the ruleset that requires approvals, along with the Claude GitHub App. She adds rules to other branches that she wants to protect from PR Steward's pushes and blocks force pushes on branches whose history she wants to keep.